Authentication for managing people in a Claude Enterprise (claude.ai) organization depends on both the kind of key and what that key is scoped to do. The Claude Admin API's user management endpoints require an Enterprise Admin API key, and its scope has to match the request being made: reading groups calls for `read:rbac_groups`, for example. When the request is written in cURL, two headers go together, `anthropic-version` for the API version and `x-api-key` for the key.